**Turn structure in adaptive and extended thinking**

Turn structure covers when thinking occurs in a Claude API conversation and which block opens an assistant turn. On a model that accepts both modes, such as Claude Sonnet 4.6 (where extended thinking is deprecated), the two differ:

| | Extended (`"enabled"`) | Adaptive (`"adaptive"`) |
| --- | --- | --- |
| Thinking happens | At the start of each assistant turn | When the request calls for it |
| Final assistant turn | Must start with a thinking block | Can start with any block |

The column labels are `thinking.type` values. Adaptive thinking is the looser mode on both points.